Before approving a 12-second, 1080p clip made from one product photo, a marketing operations lead wants two checks from the terminal: what it will cost, and what the model registry says about that model.

The QuickDesign skill's card for `seedance-2.0-i2v` (Seedance 2.0 Image-to-Video), in the anthropics/claude-plugins-community repository, gives a QuickDesign CLI command for each check:

```bash
quickdesign cost seedance-2.0-i2v -d 12 -r 1080p
quickdesign video models | jq '.data[] | select(.slug=="seedance-2.0-i2v")'
```

The first line returns the cost for the model with `-d 12` and `-r 1080p`. The second lists the video models and uses `jq` to keep only the entry whose `slug` is `seedance-2.0-i2v`. The card supplies these commands for reference only: it marks the model as niche and says defaults must come from `seedance-2.0-r2v`, Seedance 2.0 reference-to-video.